**An interrupt during approval in Claude Managed Agents**

While a person is deciding whether to approve a custom tool call in a Claude Managed Agents session, an interrupt can close that call. A simple client doesn't notice and still executes the tool in your application. The client in question follows the right basic order, with confirmation first, execution second and the `user.custom_tool_result` last, but it adds no check that the call is still open. The first step in that order, sent before the tool runs, is the `user.tool_confirmation` event.